Every Messages API call from a hotel-housekeeping scheduler started returning 403 `permission_error` once the team restricted its Claude organization. The developer is puzzled, since she entered `10.0.0.0/8`, the range that her internal monitoring shows for all the servers.

That range is private. IP allowlisting (beta) compares each covered request's public IP address with the organization's list, so private ranges don't belong on it. She should enter the public addresses that the traffic leaves the company network from.

Suppose the servers go out through a proxy shared with other customers. Listing the proxy's address restores access, with a cost: an attacker holding a leaked API key or a stolen sign-in could potentially use it through that same proxy.